The `production_output` and `inventory` tabs of the claude-for-manufacturing plugin's consolidated dataset report quantities differently. On `production_output`, the quantities are `qty_good` and `qty_scrap`, each paired with a unit of measure in `uom`. On `inventory`, the quantity is what is on hand at the row's location, so a part stored in two places takes two rows. The dataset contract says those per-location rows are what containment reads. One of its example production rows shows 486 good and 14 scrap:

```
Fairview,mes_export,prod-output-20260907.csv:412,2026-09-07T14:22:00-04:00,
matched,,WO-88201,WO-88201,PN-4471-B,PN-4471-B,,486,14,each,2
```